**The Claude Security API and webhooks**

The Claude Security API, new in Anthropic's October 21, 2026 release, lets teams integrate the vulnerability scanning product into their existing workflows. It supports listing and reading projects and findings, resolving or reopening findings, and creating and managing projects and their repositories. Webhooks can also notify a team's systems when a new finding lands.